For guided, end-to-end work on an Xsolla shop, from setting up a merchant and designing a catalog through Login/NewID, Pay Station and webhooks to building and branding the storefront, the Claude marketplace on claude.com lists a plugin made up of agent skills. Those workflows call Xsolla REST APIs directly, according to its listing. The plugin's name is the Xsolla AI Toolkit.